At a chain of veterinary clinics, the bot that drafts appointment reminders calls Claude with a personal key belonging to Dana, who hands in her notice on Monday. Personal keys stop working when their user is removed from the organization, so the bot needs an identity that isn't a person.

Claude Platform provides one in the service account, a non-human identity whose ID starts with `svac_`. Service account keys and Workload Identity Federation (WIF) tokens act as it. A service account key keeps working after the user who created it is removed, and stops if the service account is archived.

In a Claude Console organization, the Admin API creates and manages service accounts. Those endpoints require an access token with the `org:admin` scope, sent in the `authorization: Bearer` header; a Console Admin API key isn't accepted. The key itself is created in the Claude Console.